**Decision Guide: When to Use Rockhopper MCP**

Rockhopper MCP joins a team's governed spreadsheets, presentations and documents to an AI assistant, which can then fetch a critical file's latest version, change history and approval status as the user works. Rockhopper suggests using it when "you're already working on something bigger." The situations below show which capability fits which need.

**If you are writing a report or a board deck,** have the assistant bring the latest approved version of the model or metric directly into your draft. Rockhopper's claim is that you will then never be working from a stale copy.

**If you are about to sign off on a file,** ask what changed between versions. The comparison goes down to the cell, and each edit is identified as the work of either a person or an AI agent. This is the capability to choose when both colleagues and AI agents have been editing the same spreadsheet.

**If you have fallen behind on a discussion,** use the comment features. The threads on a file can be read, answered and resolved in a single place, so there is no need to search through email and chat. Four tools handle comments: `get_file_comments`, `add_comment`, `reply_to_comment` and `resolve_comment`.

These needs can arise together. A person preparing a report might read the comment threads on a spreadsheet, look at the cell-level changes being discussed and then pull the latest approved figures into the draft.